**Removing an uploaded file from a Go program**

To get rid of a file held in Anthropic's beta Files API, an HTTP DELETE goes to /v1/files/{file_id}, where the last segment identifies the file. Go code makes that request with the Anthropic Go SDK method `client.Beta.Files.Delete`. Supply the context, then the ID, then the `anthropic.BetaFileDeleteParams` struct, and receive an `*anthropic.BetaDeletedFile` along with an `error`.

```go
// body: anthropic.BetaFileDeleteParams
deleted, err := client.Beta.Files.Delete(ctx, fileID, body)
if err != nil {
	return err
}
```